**Where the official TypeScript code for the Claude API is kept**

Five platform clients ship as separate packages from one repository that also holds the main TypeScript SDK for the Claude API. Their directories follow this pattern:

```
packages/{aws,bedrock,foundry,google-cloud,vertex}-sdk
```

The main SDK combines two kinds of code. One layer is generated, and the layer above it is written by hand: middleware, credentials, tool runners, streams and helpers. The repository is anthropics/anthropic-sdk-typescript, and the official SDK it contains is the package `@anthropic-ai/sdk`.